**Glossary for getting Enterprise Frontier Safeguards on Claude Platform on AWS**

Enterprise Frontier Safeguards (EFS) is in beta. These entries define terms that an Organization Admin meets while obtaining access on Claude Platform on AWS.

**Access to EFS.** The state an organization reaches once two conditions both hold. Its EFS terms have been accepted, and Anthropic has the no-PHI record on file. Either condition alone is not enough.

**No-PHI record.** Anthropic's record that the organization doesn't process protected health information (PHI). The record has a cost: an organization that has it is ruled out of HIPAA readiness.

**Access Transparency.** A feature that records when Anthropic personnel access the data it covers. On Claude Platform on AWS it is switched on one workspace at a time, either when EFS is turned on for the workspace or when a customer-managed key is attached to it. After that it can't be turned off. If you offer EFS to your customers, different rules apply in the organization that carries their traffic.

**Safety Case and Transcript storage.** A storage connection that lets your team read kept copies of API requests and responses. After an organization gets access, workspaces configured to retain data may keep such copies. Without this connection, your team can read a copy only when Anthropic flags it for your review.

**Anthropic access programs.** Some of these programs can't be combined with EFS. Tell your Anthropic account team or Anthropic support which ones your organizations use.

**Cyber Verification Program.** A program that you can combine with EFS.